A hiking-trail chatbot in Go tags each line of its log with the speaker's name and separately collects what the hiker typed. Both jobs compared a role field with a constant, and that no longer works in v2 of the Claude API's Go SDK, the version for API version `2026-10-21`. The `MessageParamRole` and `BetaMessageParamRole` types are gone, along with their constants.

`MessageParam` is now a union, which offers two ways to learn the role. Collecting the hiker's blocks suits a test of which field is set:

```go
if message.OfUser != nil {
	blocks = message.OfUser.Content
}
```

The log tag needs the role as text, and `message.GetRole()` supplies it as a pointer to a `string`. That pointer is `nil` when none of `OfUser`, `OfAssistant`, and `OfSystem` is set, so the logger should check it before dereferencing.